What engineers receive under traditional planning is several steps removed from the originator's meaning. The cause is repeated handoff: an idea becomes a backlog entry, is shaped into user stories, is given story points and is discussed in refinement meetings, and each transfer changes who owns it. This critique comes from Anthropic's AI-native SDLC playbook, which sets it against an approach where the originator brainstorms with Claude and writes the result as `intent.md`, a proto-spec in their own terms.